**Q: How can I see what an existing TRES Finance rollup rule has really done since it started running?**

Count the rollups that it produced. The `tres-rollup-rules` skill in the TRES Finance plugin for Claude Code does this with the following GraphQL filter, where `<rule_id>` is the rule's id:

```graphql
subTransaction(type_In: ["rollup","rollup_fee"], typeId: "<rule_id>")
```

`typeId` means the rollup rule id only when it is paired with a rollup type, as it is here.

The skill treats a rule as ineffective only if two conditions hold together: the rule has produced about nothing, and it matches about nothing now. A low current match count is not enough, because a running rule has already consolidated its pool of sub-transactions.